**Does `timeout` measure time to first byte or the whole response?**

*I'm sizing limits for a service on the Anthropic TypeScript SDK that makes plain calls, streams, and file downloads. What does the clock cover?*

The answer differs by request type. On a non-streaming request, the Claude API sends its headers only once the response is complete, so `timeout` spans the entire time Claude takes to respond. Reading the response body counts against the limit too. Size it for your longest expected answer.

Streaming requests and file downloads are timed only until the response headers arrive. After a stream has started, `timeout` won't end it, so it can't serve as a cap on total stream duration. To stop a `client.messages.stream()` stream, call `abort()` on it. In all cases the limit is per attempt.